# Writing a URL lint for Claude Managed Agents vault credentials (Python)

An agent declares MCP (Model Context Protocol) servers by `url`, and a vault holds their credentials under `mcp_server_url`. Those credentials, of type `mcp_oauth` or `static_bearer`, are the only way to authenticate an MCP server, and the token is injected automatically when the two URLs match. When none matches, the platform still tries the connection, unauthenticated. A small check in your own build can catch that drift earlier.

A plain string comparison would raise false alarms, because the platform's matching is normalized rather than byte-exact. This standard-library function approximates its rules for local use:

```python
from urllib.parse import urlsplit

DEFAULT_PORTS = {"http": 80, "https": 443}

def normalize(url):
    parts = urlsplit(url)
    scheme = parts.scheme.lower()
    host = parts.hostname.lower()
    port = parts.port
    if port == DEFAULT_PORTS.get(scheme):
        port = None
    return (scheme, host, port, parts.path.rstrip("/"))

declared = normalize("https://mcp.linear.app/mcp")
assert normalize("HTTPS://MCP.Linear.app:443/mcp/") == declared
assert normalize("https://mcp.linear.app:8443/mcp") != declared
assert normalize("https://mcp.linear.app/other") != declared
assert normalize("https://eu.mcp.linear.app/mcp") != declared
```

The first assertion combines the differences that are forgiven: scheme and host are lowercased, an explicit default port is dropped, and the trailing slash is stripped. The other three assertions cover the differences that break a match, namely a non-default port, another path and another subdomain.

Run `normalize` over every `url` in the agent's `mcp_servers` array and over the `mcp_server_url` values you store in the vault. Flag any declared server that needs authentication and has no counterpart.